Where does the configuration for Claude's OpenTelemetry traces go? That depends on which component should produce them. Work done in application code, namely installing the Anthropic SDK and registering a tracer provider, yields SDK tracing. Work done in the Claude Console or through the Admin API, namely adding a destination, yields API tracing. A team wanting the two combined completes the code step as well as the Console or Admin API step.